During a livestreamed coding session, the developer of a radio show-notes generator left a terminal open for several seconds with a Claude Developer API key on screen. The station uses several keys, and he wants to see whether this one now carries traffic that isn't his.

The Usage and Cost Analytics API can track each Developer API key's usage. He groups its results by `api_key_id` and looks at the usage for the exposed key.

His OpenTelemetry traces are the wrong place to check. Delivery of spans, the individual steps in a trace, is best effort, and a caller can omit a request's spans by turning off the sampled flag in the `traceparent` header. The Usage and Cost Analytics API also counts requests without spans, typically within 4 hours.